**Adaptive thinking in the Claude Messages API**

Adaptive thinking is the recommended form of extended thinking for Fable / Mythos 5, 5.1 and 5.2, for Opus 4.6 and later, and for Sonnet 4.6 and later. A request to the Claude Messages API selects it through the `thinking` object in the JSON body, with `type` set to `adaptive`:

```json
"thinking": {"type": "adaptive"}
```

The same object works in a raw HTTP request sent with cURL to `https://api.anthropic.com/v1/messages`.